**Q: Can the alt-style text for a figure add a bit of context that isn't drawn, like saying a coin is one of the smaller ones?**

Under the k12-check-for-understanding skill in Anthropic's anthropics/k12-teacher-skills repository, it cannot. A figure's description, the text an inline SVG carries so a student can work the item from words alone, must state only what the picture carries.

Comparisons are the case the skill calls out: a comparison needs both things drawn. If the page shows a single coin, the phrase "one of the smaller coins in the jar" reports something no reader can see, because no other coins are drawn to compare it with.